Noor's team has run Claude Code against the location `global` for weeks. A teammate proposes moving everyone to one specific Google Cloud region and assumes that the same models will be there.

That assumption needs checking. On Claude Models on Google Cloud (Google managed), a model can be missing from a location. Some Claude models are offered only on `global` or on multi-region locations such as `eu` and `us`, and not in specific regions. Whenever Noor changes region, she should verify that her models are available there.

In Claude Code, `/setup-vertex` reopens the wizard where the region is changed, and that wizard verifies which Claude models the project can invoke. Afterward, `/status` shows the region and the resolved model. A "model not found" 404 error after the move is a prompt to confirm the model's availability in the location she specified.